Nadia's long-running refactoring branch keeps collecting merges from `main` that she didn't make. She accepts a merge when there is a real conflict, but she doesn't want one every time her branch lags by a few commits.

The merges come from PR Steward, the Claude Code agent that works on the GitHub pull requests you open. A personal setting decides when it merges the base branch, the branch that a pull request targets, into yours. Nadia opens **PR Steward** in **Settings > Code** on claude.ai with **Customize** selected and finds **Update your branch from the base**. It takes one of three values:

* **When it falls behind**
* **Only on conflicts**
* **Never**

She picks **Only on conflicts**. The setting is available while the **Failing CI and merge conflicts** toggle is on, and the change applies to later starts of PR Steward.